**Q: My Claude Code plugin is just one skill. Can I skip the folder nesting and drop `SKILL.md` at the top level?**

You can, under two conditions: the plugin has no `skills/` directory, and its manifest has no `skills` key. In that case Claude Code loads a `SKILL.md` at the plugin root as a single skill.

Be sure to give it a `name` in the frontmatter. Without one, a marketplace install names the skill after its cache directory rather than after your plugin.

```markdown
---
name: review
description: Reviews a pull request for style and test coverage. Use when asked to review code.
---

Review the changed files. Report style problems first, then missing tests.
```